**Sorting the causes when an MCP server will not start**

A wrong executable location, an absent file or a permission problem points to a path issue, and one remedy to try is setting `command` to an absolute path in a config such as Claude Desktop's `claude_desktop_config.json`. Broken JSON, an omitted required field or a value of the wrong type is a configuration error. A variable that is missing or set incorrectly, or a permission restriction, is an environment problem. Those three categories are the common startup problems of Model Context Protocol (MCP) servers.